# Briefing: OpenShell issues recorded by the openshell-policy quickstart

The anthropics/claude-quickstarts GitHub repository includes `managed-agents/self-hosted-sandboxes/openshell-policy/`, a reference implementation that caps the network access of Claude Managed Agents sessions running in NVIDIA OpenShell sandboxes. Its `ISSUES.md` file collects the problems that running the project against OpenShell turned up, written for OpenShell's maintainers to confirm and fix. Every entry gives what was run, what happened, what was expected, and what the repository does in the meantime. Once an issue is fixed upstream, the workaround named in its entry can go.

**Where the issues were seen.** Unless an entry is marked otherwise, the setting was OpenShell 0.1.2, with gateway, supervisor and sandbox images tagged `:0.1.2`, the docker compute driver, and the gateway in a container with mTLS. The host ran Docker Desktop 29.8 on Apple silicon, using the configuration in `stack/openshell/`.

**The eight numbered issues:**

1. OCSF JSON, the structured audit export, is never written under the docker driver.
2. The log stream carries OCSF events as text only.
3. The policy advisor guide never reaches the workload.
4. Draft policies carry both `port` and `ports`, which the prover rejects.
5. `config preflight` passes a docker-driver TLS config that cannot start.
6. A crash-looping gateway leaves a container that blocks its next start.
7. Denied connections are refused, not answered with the documented 403.
8. Docker Desktop needs the gateway on the VM's host network, and this is undocumented, which makes it a setup trap on macOS.

**Two unnumbered entries.** The project marks binary rules extending to child processes as not an issue. It lists sandbox JWT expiry as not yet re-checked on 0.1.2.